Agents, model choice, design and Claude Code were among the subjects of recorded talks that Anthropic speakers gave in London on 19 May 2026. On agents, there were "Memory and dreaming for self-learning agents" and "How to get to production faster with Claude Managed Agents." Model choice was the topic of "Picking the right model," and design of "Designing with Claude: From prompt to production." Claude Code was covered in "What's new in Claude Code" and "Beyond the basics with Claude Code." These sessions, together with the opening keynote, were part of Code with Claude London.